**Finance Toolkit: calculated metrics for AI assistants**

Finance Toolkit is a plugin listed in the Claude marketplace. Its listing says that it gives AI assistants access to 200+ financial metrics "calculated transparently from raw financial statements, not pulled from third-party endpoints." The distinction in that phrase concerns where a number comes from. A metric can be fetched ready-made from another provider's service, or it can be computed from the underlying statements, and the listing places Finance Toolkit in the second group.

The listing divides the coverage into three kinds of data and four counted families of measures. The data are financial statements, historical prices and analyst estimates. The counted families are these:

- 80+ fundamental ratios
- 30+ technical indicators
- 20+ risk and performance metrics
- 50+ macro and fixed income indicators

An assistant reaches this material through tools, the named functions that a plugin exposes. Finance Toolkit lists 24 of them, in this order:

1. `efficiency`
2. `liquidity`
3. `profitability`
4. `solvency`
5. `valuation`
6. `breadth`
7. `momentum`
8. `overlap`
9. `volatility`
10. `models`
11. `performance`
12. `risk`
13. `options`
14. `government`
15. `macroeconomics`
16. `environment`
17. `jobs`
18. `rates`
19. `fixed_income`
20. `discovery`
21. `market_data`
22. `search_categories`
23. `search_by_category`
24. `search_metrics`

With 24 tools and more than 200 metrics, Finance Toolkit has far more metrics than it has tools.